A plant-care chat app built on the Claude API averaged nine seconds per reply during an evening rush. Its developer shortened the prompt, timed it again just after dawn, and got six seconds. She is ready to announce a three-second gain.

That comparison is invalid. Latency on the Claude API varies with traffic load and time of day, so the dawn figure could have dropped with no change to the prompt at all. The `/claude-api latency-optimize` workflow handles this with a fixed rule: compare within one run. The current setup and the proposed change are timed beside each other, on the same tasks, from the same client. For the plant-care app, that means one run from one machine that sends the same set of plant questions through both the old prompt and the new one. The evening figure is discarded as a baseline, like any number recorded earlier.